**Q: I've been told that the full path to my config file, starting at my home directory, will cause trouble once other people install my Claude Code plugin. True?**

True, according to the examples in the command-development skill of the plugin-dev plugin (anthropics/claude-plugins-official). They list hardcoding plugin paths as a common mistake because a hardcoded path breaks on different installations. A path built on `${CLAUDE_PLUGIN_ROOT}`, the environment variable for the plugin's root, works everywhere:

```markdown
# Wrong - breaks on different installations
@/home/user/.claude/plugins/my-plugin/config.json

# Correct - works everywhere
@${CLAUDE_PLUGIN_ROOT}/config.json
```

Each line uses the @ syntax, which references a file from within a command. The wrong version spells out one user's home directory, while the correct version leaves the plugin's location to the variable.